**Q: I'm scoping a project on Claude Managed Agents. What pieces do I get to build with?**

There are eight building blocks, and together they deliver a fully managed, stateful agent experience:

- **Agents:** definitions with specific tools, personas and capabilities.
- **Sessions:** individual runs that you start from your own application.
- **Environments:** sandboxes with the right packages and network controls.
- **Tools:** what the agent can call, including custom tools on your back end.
- **MCP:** connections to services such as Slack and Asana.
- **Memory:** a store that the agent reads before starting and writes to when done.
- **Outcomes:** rubrics and graders that define and check what done looks like.
- **Multi-agent coordination:** coordinators that delegate to specialists.